**I'm delegating some admin work through custom roles. Could one of those people quietly promote themselves?**

Only with one specific permission. In Claude Enterprise, a member in a custom role can give themselves more access only if their role includes Identity & Access set to Manage. That admin permission covers editing roles and groups, so it can be used to change role definitions, including the holder's own. Reserve Identity & Access at Manage for trusted security and IT administrators. A role that delegates other areas, such as billing, without that permission doesn't let its members expand their own access. Organization settings > Roles shows which admin permissions each custom role grants.